"Getting good at Claude: A research-backed curriculum" is a 6-minute tutorial listed under "Teach and facilitate" in Claude Academy's AI Fluency collection. Two more tutorials sit beside it: "Anthropic Education Report: The AI Fluency Index", which takes 10 minutes, and "A discussion guide for the AI Fluency Index", which also takes 10 minutes.